**`third_party_interactive_content_enabled` and `work_across_apps_enabled`**

Within the Claude Compliance API's effective organization settings, fetched with `GET /v1/compliance/organizations/{organization_id}/settings`, `third_party_interactive_content_enabled` reports whether Claude can show maps, images, and other visual content from third-party services. Admins see it as "Interactive content". `work_across_apps_enabled`, labeled "Let Claude work across apps", reports whether Claude can share context between apps such as Excel and PowerPoint. Each has a boolean `value`.